**Finding organizations by who leads them**

A corporate giving manager named Alisha has been asked to shortlist environmental groups in California led by people of color. Reading staff pages on dozens of websites has produced a short and uneven list.

Organization search in the Candid connector, a beta integration for paid Claude plans, handles this kind of request. It lets Claude find nonprofits and foundations by name, mission, location, work area, transparency seal, or leadership demographics. The demographic categories are women, BIPOC, LGBTQ+, and people with disabilities. A transparency seal is Candid's Bronze, Silver, Gold, or Platinum level, which indicates how comprehensive an organization's information is.

With the connector enabled, Alisha can combine three of these criteria in one prompt:

```
Environmental organizations in California with BIPOC leadership
```